Terminal results are the `span.outcome_evaluation_end` values that close an outcome (rubric-graded work) in Claude Managed Agents (beta) and allow another to be chained. There are four:

- `satisfied`: the artifact meets the rubric.
- `max_iterations_reached`: grading has stopped, though the agent may run one final revision before going idle.
- `failed`: the rubric fundamentally doesn't match the task.
- `interrupted`: a `user.interrupt` arrived while the outcome was active.

The remaining value, `needs_revision`, starts another iteration, so the next `user.define_outcome` has to wait.